`bill_to` sits in the `billing_policy` body field of a Claude API request under Linked billing (beta) and picks the payer. The value `user_profile` charges the linked customer named in the `anthropic-user-profile-id` header, and `self` charges the developer.

```json
"billing_policy": {"bill_to": "user_profile"}
```

Because the value is set per request, a developer can bill some of a customer's usage to that customer and cover the remainder, unless Anthropic has limited the developer's organization to billing customers. Requests that send `billing_policy` need the beta header value `user-profiles-billing-2026-10-01`.